A finance director reviewing automation pitches distrusts impressive first-week numbers and asks what happened later. For Duvo's work with the online grocer Rohlik Group, Anthropic's case study gives both points in time. The first week produced €1.45M in annualized savings from price monitoring and supplier outreach. Across three months, the figure grew to €2.8M+ in annualized savings, drawn from processes that had never been systematically run. Olin Novák, CRO at Rohlik Group, explained the scope of the early result: "That was one process," he said. "We're now running dozens." Both amounts are annualized savings for this one customer of Duvo, whose agents are built entirely on Claude.